A developer at a tutoring startup lets staff pick a model name in an admin form. When someone mistypes it, the app shows a vague "bad request" message, because the error looked the same as other invalid requests and he could not tell the cases apart.

Version 0.3.144 of the Claude Agent SDK for TypeScript gave this case its own value. From that release, assistant messages and `StopFailure` hooks report `error: 'model_not_found'` when the selected model doesn't exist or isn't available. Earlier versions reported the generic `'invalid_request'`.

He can now check for `error === 'model_not_found'`, on the assistant message or in a `StopFailure` hook, and ask staff to choose another model. His message should cover both causes, since the value applies to a nonexistent model and to an unavailable one. Code that caught this situation through `'invalid_request'` needs the new value.